# Troubleshooting Claude's Add custom connector dialog

These entries cover settings that seem missing or unavailable while you add a remote MCP (Model Context Protocol) server to Claude as a custom connector. The dialog has more than one form, so check which labels yours uses.

**Sign in when needed isn't listed.**
This option makes Claude connect without credentials and prompt users to sign in when the server asks, whereas **OAuth** (or **Sign in now**) has each user sign in before using the connector. Choose **OAuth**, then enable **Sign in when needed** in the three-dot menu under **Other options**.

**There is no API key option.**
Choose **No sign-in** and enter the key under **Request headers**. Where **API key** is offered, Claude stores the key as the connector's credential, and everyone using the connector shares it.

**The header fields can't be found.**
In a dialog with Sign-in or Authentication choices, extra headers are under **Additional headers** when **API key** is chosen and under **Request headers** for other options. Open **Advanced** if you see neither. If **API key** is one of the choices and you picked **No sign-in**, the headers are hidden.

**`Authorization` can't be set as a header.**
On an OAuth connection, OAuth itself uses `Authorization`, so it can't be configured as a request header. Other headers can accompany the OAuth bearer token on every request, for example a routing header for a tunnel or gateway.

**The connector uses the SSE transport.**
A server URL that ends in `/sse` selects SSE, the older transport. If the dialog has **Advanced > Transport**, alter it only when the server's documentation says to.